**I assumed "do no harm" in healthcare AI was only about what clinicians see on screen. Does Epic apply it any earlier?**

It does. Seth Hain, SVP of R&D at Epic, told Anthropic that because the company works in healthcare it takes "do no harm" seriously, and that this starts with Epic's own development pipelines. He named two parts of that work. One is understanding how to raise the quality of code as it goes out the door. The other is working out how to use new capabilities, like skills and MCP servers, to carry out additional checks that Epic could not do before. Hain presented this as one of several layers of building trust in AI in a clinical setting.